**Decision guide: which Zoom Team Chat scope fits the feature?**

A granular OAuth scope is the permission string that a Zoom API endpoint lists. The answers here match the scope reference in the Zoom plugin for Claude, from Anthropic's knowledge-work-plugins repository. "Admin variant" means the same string with `:admin` added.

**Does the feature set reminders?** Creating one uses `team_chat:write:reminder`, listing uses `team_chat:read:list_reminders`, and deleting a reminder for a message uses `team_chat:delete:reminder`. None has an admin variant.

**Does it work with bookmarks, pins or scheduled messages?** These also lack admin variants. Bookmarks are listed with `team_chat:read:list_bookmarks` and added or removed with `team_chat:update:bookmark`. Pinned messages are listed with `team_chat:read:list_pinned_messages`, and operations on a channel message use `team_chat:update:pin_message`. Scheduled messages are listed with `team_chat:read:list_scheduled_messages` and deleted with `team_chat:delete:scheduled_message`.

**Does it star conversations or list sessions?** Choose `team_chat:update:chat_control` to star or unstar a channel or contact user, and `team_chat:read:list_user_sessions` to list a user's chat sessions. Both offer admin variants.

**Does it track read status, react or open threads?** The scopes are `team_chat:update:message_status` for marking a message read or unread, `team_chat:update:message_emoji` for reacting, and `team_chat:read:thread_message` for retrieving a thread. All three have admin variants.

**Does it look people up?** A user's contact list needs `team_chat:read:list_contacts`, and a user's contact details need `team_chat:read:contact`. A search of company contacts switches to the `contact` prefix, with `contact:read:list_contacts` or `contact:read:list_contacts:admin`.